A Go project pinned to one version of the Claude API Go SDK can still name Claude Opus 5.6, whether or not that version defines a typed constant for it. What makes this possible is the plain string id, which is valid on any SDK version:

```go
Model: "claude-opus-5-6",
```

Developers who would rather use an `anthropic.ModelClaude*` constant should first look in the SDK release notes, because a release may lack constants for current models.